A budget administrator at a hospital supplier already manages spending caps for each team through the spend-limits API. Now he wants to place each team's connector activity beside its cap, and he has started a spreadsheet that matches teams by typing their names.

Get Connector Usage (`GET /v1/organizations/analytics/connectors`, beta) supplies a shared key instead. Its `rbac_group_id` field is the tagged identifier of an RBAC (role-based access control) group, in the form `rbac_group_...`, spelled the same way as in the spend-limits API. The field is present only when the request grouped by `rbac_group_id`:

```bash
curl -g "https://api.anthropic.com/v1/organizations/analytics/connectors?date=2026-09-14&group_by[]=rbac_group_id" \
    -H 'anthropic-version: 2026-10-21' \
    -H "Authorization: Bearer $ANTHROPIC_API_KEY"
```

He joins the two datasets on that identifier. The organization must be on a Claude Enterprise plan, and the API key needs the `read:analytics` scope.